`BetaManagedAgentsMultiagentWorkflowsParams` is the multiagent workflows setting of the Claude Managed Agents beta Agents API, and it states whether an agent can start workflow runs. It comes in two variants. With `type: "enabled"` (`BetaManagedAgentsMultiagentWorkflowsEnabledParams`), the agent can start workflow runs. With `type: "disabled"` (`BetaManagedAgentsMultiagentWorkflowsDisabledParams`), it cannot. The disabled variant consists of the `type` field:

```json
{ "type": "disabled" }
```